**`resources->add()` in PHP and `resources.add` in Ruby**

`$client->beta->sessions->resources->add()` (PHP) and `client.beta.sessions.resources.add` (Ruby v2) add a resource to a beta Claude Managed Agents session. In the SDK versions for API version `2026-10-21`, neither needs the type passed in. PHP's `type` argument defaults to `'file'`, and if you supply it, it has to be the string. Ruby's `type:` keyword has a default as well. On the PHP classes whose one-value enum was removed, `withType()` likewise accepts only the string.